Kofi's Go backend for a grocery comparison site lets Claude check prices at several stores. His homemade loop runs each requested lookup one after another and then stitches the answers into the message list by hand.

The Anthropic Go SDK's `BetaToolRunner`, created with `client.Beta.Messages.NewToolRunner`, handles this conversation loop automatically. On each iteration it sends the current messages to Claude and looks at the returned message's `StopReason`, the field that says why Claude stopped. When that value is `tool_use`, the runner executes the requested tools in parallel and adds the results to the conversation, ready for the next request.

If a message requests three of Kofi's price lookups, they run in parallel instead of in sequence. He defines each lookup as a `BetaTool` with the `toolrunner` package and hands the list to the runner, which replaces both his sequential execution and his stitching code.